**Threshold compaction and on-demand compaction**

Threshold compaction is the automatic form of compaction on Claude Platform. Once a conversation reaches a token threshold, the Claude API summarizes the older context inside the request. On-demand compaction is a Messages API feature with a different trigger: Claude writes a summary when the application asks for one, and that summary replaces the earlier messages of the conversation. Both work by summarizing, and they differ in whether a token count or the application starts the process.